**Changing a form by asking**

An IT support request form might need a priority dropdown and a department selector added after it was first built. A user can ask for that change in a Claude conversation, and the same approach covers removing or reordering fields and customizing layouts and themes. Updates like these can be made at any time. The capability belongs to the Jotform connector for Claude, whose listing uses the IT form as an example of editing an existing form.